**I have the Admin role on our Claude Team plan, so I assumed I could push our brand design system out to everybody. Am I missing a button?**

The Admin role doesn't include that. In Claude Artifacts on Team and Enterprise plans, only an organization Owner or Primary Owner can share a design system with everyone in the organization and set or remove the organization default. Members with the User, Admin, or a custom role can't do either. What you can do, like any user with access to design systems, is create one, share it with specific people, and delete your own. Deleting somebody else's design system that's shared with everyone is also reserved for an Owner or Primary Owner, although a design system's owner can delete it.